A building contractor gets an email from Claude saying that an architect has invited him to an artifact with the renovation plan. He has a Claude account under his personal address, but the email arrived at his work address.

Email invitations to artifacts are in beta and work only for the person invited. The email shows the inviter's address and the access he'll have. To open the artifact, he clicks "View invitation," signs in to Claude in a web browser with the address the invitation was sent to, and clicks "Accept and open." His work address is therefore the one to use, and if it has no Claude account, he needs to create one with that address first.

To return later, he opens the link in the invitation email again or bookmarks the artifact.